An electrical contractor sends a dozen bids a month and could not say which ones he lost on price, or to whom.

The proposal-builder skill in Anthropic's small-business plugin tells Claude that after a proposal is sent, it should record what happened: won, lost or no response, with the final price and the reason if known. Won proposals become tomorrow's comparables, the past jobs from which new prices are built.

The pricing method treats lost proposals as just as valuable. Its example is knowing that USD 18,650 lost the Ridgeline job to a competitor at USD 16,000, which it calls the only way the next quote gets sharper. The method adds that nothing else in the plugin captures this, and that owners almost never track it themselves.